Adaptive thinking is chosen in the JSON body of a request to the Claude Messages API. The sample request that Anthropic gives for the beta Create a Message endpoint pairs it with `claude-opus-5-5`. To make the same choice, add a top-level object whose `type` is `"adaptive"`, and name that object `thinking`, as the last line of this body does.

```json
{
  "max_tokens": 1024,
  "messages": [{"content": "Hello, world", "role": "user"}],
  "model": "claude-opus-5-5",
  "thinking": {"type": "adaptive"}
}
```